**Sub-registry ecosystem of the MCP Registry**

Sub-registries further distribute metadata about Model Context Protocol (MCP) servers, and the MCP Registry Working Group lists the sub-registry ecosystem among the things it owns. The group's charter includes a success criterion on this point: an active ecosystem of sub-registries that consumes the API of the official MCP Registry, the open catalog of publicly available MCP servers hosted at `registry.modelcontextprotocol.io`. The criterion is about sub-registries actually using the official API.